**Q: Pretty sure `claude plugin add <source>` is how you add plugins in Claude Code, yet I get `error: unknown command 'add'`. What gives?**

Claude Code has no `claude plugin add` command, which is what the error is telling you. The right replacement depends on your goal.

To add a marketplace, meaning a catalog Claude Code installs plugins from, run:

```shell
claude plugin marketplace add <source>
```

To install a plugin, run:

```shell
claude plugin install <plugin>@<marketplace>
```

So `add` goes under `marketplace` and takes a source, while plugins are brought in with `install` and named as plugin, `@`, marketplace.